Every attempt by a school's timetable assistant to reach the Claude API with its Okta identity ends in a `401` reading `Authentication failed`. When connecting Okta, the developer had entered the bare domain, `https://acme.okta.com`.

That value is the likely fault. In Workload Identity Federation, a federation issuer registers the identity provider whose JWTs Anthropic exchanges for access tokens, and an `issuer_url` mismatch is the most common Okta-side cause of a failed exchange. The URL must include the `/oauth2/<auth-server-id>` path:

```json
{
  "name": "okta-prod",
  "issuer_url": "https://acme.okta.com/oauth2/aus1a2b3c4d5e6f7g8h9",
  "jwks": { "type": "discovery" }
}
```

The Okta org authorization server, whose token endpoint is `/oauth2/v1/token` with no server ID, is not usable, because Okta does not publish signing keys for its tokens. A custom authorization server is required, and the built-in one at `/oauth2/default` counts as custom.